# Design Note: Running Python Agent SDK Sessions Across Several Hosts

**Context.** Our workers run on Linux hosts, and a session started on one worker may need to continue on another. This note records the `ClaudeAgentOptions` fields we chose in the Python Agent SDK.

**Transcript storage.** We pass a `SessionStore` implementation in `session_store`. The SDK mirrors session transcripts to that external backend so another host can resume them. When a worker resumes, `load_timeout_ms` caps each `session_store.load()` and `list_subkeys()` call made during resume materialization. The default is `60000` milliseconds, and we double it because our backend is slow.

**Flush timing.** The `session_store_flush` field decides when mirrored entries reach the store. Its default, `"batched"`, flushes once per turn or when the buffer fills. We use `"eager"`, which triggers a background flush after every frame. In local development, where `session_store` is `None`, the field is ignored.

**Process identity.** The `user` field sets the OS account that the Claude Code subprocess runs as on POSIX platforms. It doesn't give the subprocess a fresh environment. Claude Code keeps the parent's groups and environment variables, `HOME` included, and runs in `cwd`.

**Token budget.** Each job carries an API-side token budget through `task_budget`. The SDK sends it as `output_config.task_budget` with the `task-budgets-2026-03-13` beta header.

```python
from claude_agent_sdk import ClaudeAgentOptions


def worker_options(store, workdir):
    return ClaudeAgentOptions(
        session_store=store,
        session_store_flush="eager",
        load_timeout_ms=120000,
        user="worker",
        cwd=workdir,
        task_budget={"total": 200000},
    )
```